**I've always hand-written the loop that runs a tool and feeds the result back to Claude. Is that still necessary in Ruby?**

No. The Anthropic Ruby SDK has a tool runner, a helper under the `beta` namespace that manages the tool execution loop automatically:

```ruby
anthropic = Anthropic::Client.new

class SumInput < Anthropic::BaseModel
  required :lhs, Float
  required :rhs, Float
end

class Sum < Anthropic::BaseTool
  input_schema SumInput

  def call(expr)
    expr.lhs + expr.rhs
  end
end

anthropic.beta.messages.tool_runner(
  model: Anthropic::Model::CLAUDE_OPUS_5_6,
  max_tokens: 1024,
  messages: [{role: "user", content: "What's 15 + 7?"}],
  tools: [Sum.new]
).each_message { |message| puts message.content }
```

The method is `anthropic.beta.messages.tool_runner`. Its `tools` array holds instances of `Anthropic::BaseTool` subclasses, which is why the code passes `Sum.new`. The `each_message` block receives the messages, and here it prints their content.